Sofia, a contract developer, worries about stray clicks. She works in browser-based coding sessions where stepping back can't be reversed, and she looks after the access token for a scheduled job.

Claude Code 2.1.334 added two confirmations to Claude Code on the web that cover these moments. The first appears before Rewind in a cloud session, where there is no Undo. It includes a "Don't show again" option for people who would prefer not to see it each time.

The second appears before regenerating or deleting a scheduled task's API token. If Sofia clicks either action, she is asked to confirm first. To keep the check on Rewind, she leaves "Don't show again" unselected when that confirmation comes up.